A chief operating officer is comparing tools that would answer business data questions for a large staff. He wants to know how each one handles user access, whether there is a record of what people asked, and what attestation the vendor cites.

The Claude marketplace listing for Coefficient SuperAgent makes three claims under the heading "Enterprise ready." First, SuperAgent enforces source-level access for every user, so access is enforced at the level of the data source for each person who uses it. Second, it keeps an audit log of every question and answer. Third, the listing states "SOC 2 Type II." These are the listing's own claims about the product, alongside its statement that SuperAgent connects only to systems the admin approves.